**Onboarding letter: what our code does and what the API does in tool search**

Welcome to the team. Our agent uses the tool search tool on the Claude API with `claude-opus-5-6`, and you will debug it faster once you know which steps are ours.

Setup is our job. Every tool definition goes into the `tools` array, including those we mark `defer_loading: true`. That flag makes a tool *deferred*: it stays out of Claude's initial context until a search finds it. We may not defer everything, because at least one tool has to remain non-deferred, and normally that one is the tool search tool itself. When a request begins, Claude sees only the tool search tool and any other non-deferred tools.

The middle of the process needs nothing from us:

1. Claude runs a search when it needs additional tools.
2. The API executes that search and returns the matching tools as `tool_reference` blocks. A search yields up to 5 matches by default, and Claude can set a `limit` in its search input to change that.
3. The API expands those references into full tool definitions automatically. We write no expansion code.
4. Claude selects among the discovered tools and calls the ones that it wants.

Then control returns to us. When Claude calls a discovered tool, the response ends with `stop_reason: "tool_use"`. Our application runs that tool and sends back a `tool_result`, the same handling that we use for any tool call. The fact that search runs on the server does not mean that our tools run there too.